**Which ID form should be my primary key for organizations?**

*Our other Anthropic integrations all store `org_...` strings. Now the Compliance API hands me plain UUIDs. Did I miss a migration, and will my stored IDs work in filters?*

The two forms coexist. Most other Anthropic APIs use the `org_`-prefixed form, while the Compliance API treats the bare `uuid` from List organizations as the canonical identifier for downstream lookups. For Compliance API data, key your tables on `uuid`.

Your stored IDs remain usable for filtering. The `organization_ids[]` filter accepts either the `uuid` or the `org_`-prefixed form on the Activity Feed, on chat and message retrieval, and on the remote session list. The local session list has no organization filter at all.